**Our reconnect logic for Claude Managed Agents runs for hours, then stream requests start failing with a 400 that names `event_deltas`. We only ever ask for `agent.message`. What else could it be?**

Count the values in the failing URL. `event_deltas[]` is the query parameter that opts a stream connection in to live previews (incremental events sent while the model generates), and a 400 naming it has two possible causes: a value other than `agent.message` or `agent.thinking`, or more than 100 values in one request. Your value is valid, so the count is the suspect. Check whether each retry appends another copy of the parameter to the same URL. It needs to appear only once per event type that you preview:

```
GET /v1/sessions/{id}/events/stream?event_deltas[]=agent.message
```